Mei maintains the typed client library that her company's services use to read agent definitions. Her agents mix built-in tools, tools from an MCP (Model Context Protocol) server and home-grown tools, and she is about to declare three different permission types, one per kind of tool.

One union type is enough. In the agent object that Managed Agents returns from `POST /v1/agents` (a beta endpoint of the Claude API that requires `anthropic-beta: managed-agents-2026-04-01`), `permission_policy` is the permission policy for tool execution. It takes one of three types: `BetaManagedAgentsAlwaysAllowPolicy`, `BetaManagedAgentsAlwaysAskPolicy` or `BetaManagedAgentsAutoPolicy`. The same three options appear on tools of the `agent_toolset_20260401` toolset, on tools of an `mcp_toolset`, and on `custom` tools.

Mei should mark the field optional for custom tools only: there it can be absent when none was set, which means `always_allow`.